**Processing PDF page images at the right moment**

Henrik, an engineer at an architecture firm, has Claude Code read PDF drawings. His script collects the page images that the Read tool produces and builds thumbnails. It notes where the images are and processes them in a batch at the end of the day.

That timing no longer fits. Claude Code 2.1.335 (December 3, 2026) changed Read's PDF page images: hooks and scripts should read them while the call, and the `PostToolUse` hooks it waits for, are running, and not later. `PostToolUse` is a hook event tied to a tool call such as Read.

Henrik moves the step that reads the images into a `PostToolUse` hook that the Read call waits for. The hook copies each image to his own folder during that window, and the evening batch works from those copies.